Notes are scattered across a wiki at a podcast network whose show-notes generator runs on Claude. The lead developer wants the company to hold its own encryption key in Azure and has been piecing together the steps by hand.

What fits is customer-managed encryption keys (CMEK) with Azure Key Vault. The setup has three parts: create a key in the company's Azure Key Vault, give Anthropic access to that key, and put it to use in Claude Platform or Claude Enterprise. The same three parts apply to either product.

The developer can also drop the wiki checklist and have Claude Code set the feature up. In Claude Code, this prompt does it:

```text
/claude-api help me configure a customer-managed encryption key with Azure Key Vault
```